`rubric` is mandatory on a `user.define_outcome` event placed in `initial_events`, the list of events sent along with a session create request in Claude Managed Agents (beta). Leaving it out causes the request to be rejected with a 400 status. Apart from the list's own limits, such as allowing only one `user.define_outcome`, the event is accepted at creation under the same conditions that apply when it is sent to a session that already exists.